# Three ways to deploy the remote Microsoft 365 connector to Claude Desktop on 3P

The last setup step for Anthropic's hosted Microsoft 365 connector is adding it to the Claude Desktop configuration as a managed Model Context Protocol (MCP) server. There are three routes.

**Enterprise Admin Console.** Go to **Organization settings > Desktop 3P > Connectors**, select **Add** under **Managed MCP servers**, and choose **Microsoft 365** under **Remote templates**. On this route, **Save changes** deploys the configuration.

**In-app configuration window.** Open **Connectors**, select **Add server**, and choose the same template. After **Save Changes**, one task remains: deploying the configuration through your device-management tool.

Both template routes ask for a Client ID, a Tenant ID, and a Scope. The Client ID is the Application (client) ID of the desktop client app registered in your Microsoft Entra tenant, the Tenant ID is your Directory (tenant) ID, and the Scope is `api://07c030f6-5743-41b7-ba00-0a6e85f37c17/access_as_user offline_access`.

**JSON or plist.** If you manage configuration directly, add this entry to `managedMcpServers` with your own two IDs in place of the placeholders:

```json
{
  "name": "m365",
  "url": "https://microsoft365.mcp.claude.com/mcp",
  "transport": "http",
  "oauth": {
    "clientId": "YOUR_DESKTOP_CLIENT_APP_ID",
    "tenantId": "YOUR_DIRECTORY_TENANT_ID",
    "scope": "api://07c030f6-5743-41b7-ba00-0a6e85f37c17/access_as_user offline_access"
  }
}
```

Two cautions apply on every route. First, admin consent to the connector app approves its write scopes for all users in the tenant, so an organization that wants read-only or limited write access revokes those scopes before deploying. Second, FedRAMP and GovCloud deployments use a different connector URL and a different connector app ID in the scope string; ask your Anthropic representative for both.